Everything a small translation-subtitling service trusted was one rented server range, and the hosting contract just ended. Nobody can connect from that range anymore, and the checkbox letting admins open the settings from any address was never selected. Its Claude API calls fail, and the Claude Console is blocked for both admins.

The self-service routes out of an IP allowlist lockout are closed here. There is no listed network to reconnect from, no colleague on one who could add an address, and no remote access to the settings page.

When no admin or owner can reach that page, the remaining step is to ask Anthropic support, at support.claude.com, to turn off the allowlist, which is a beta feature. The same applies to a Claude Enterprise organization when no owner or primary owner can get in, because admins there can't change the list.